**Controlling effort and the starting model in Claude Desktop**

Version 2.110.0 (2026-09-15) gave administrators of third-party (3P) deployments three ways to govern models and effort. To cap one model, hiding its higher effort levels and keeping Code sessions within the limit, put `maxEffort` on its entry in `inferenceModels`. To choose the effort level that the default model begins with, use `defaultModelEffort`. To open each new conversation or task on the default model, with a person's model and effort changes no longer stored as their default, use `alwaysStartWithDefaultModel`.